A support technician at an organization under HIPAA gets a puzzling report. In a session Claude Desktop started, a tool was denied through `--disallowedTools`; the user's mod was refused when calling it, but a settings hook calling it went through.

This matches how Claude Code's `hipaa-default` mod treats such a start. `--disallowedTools` counts as managed only where Claude Desktop starts Claude Code through an SSH host's own launcher, or where `--managed-settings` cannot be read. At any other start by Claude Desktop, a deny sent that way holds a mod's own call wherever it holds the model's. It leaves a hook's call alone, and also the poll of a `Monitor` watch.

The exception is Claude Desktop's Terminal: a `run_in_terminal` call from a mod, hook or watch meets the denies that a mod's own `Bash` call meets at that start.